Deciding on a pending request for a higher spend limit in the Claude API takes a POST to `/approve` or `/deny` under `/v1/organizations/spend_limit_increase_requests/{spend_limit_increase_request_id}`. These are Approve Spend Limit Increase Request and Deny Spend Limit Increase Request. A GET on that ID path is Get Spend Limit Increase Request, and a GET on `/v1/organizations/spend_limit_increase_requests`, which shows the newest requests first, is List Spend Limit Increase Requests.